**Twenty minutes into a task, my Claude Managed Agents session noticed it had no way to reach our ticket system, tried a few odd things and quit. How do I catch that earlier?**

Reconcile the task against the session's resources before you create the session. A clear request isn't enough: when a tool, credential, data mount or piece of context is missing, the session finds out only mid-run, flails and gives up.

Go through the task action by action and confirm that:

- each action maps to a configured tool or MCP server;
- each MCP server has a credential in a vault;
- each referenced file is mounted, and each referenced host is reachable.

In your case, "update the ticket" would have failed one of these checks before the first run.